Before writing a Model Context Protocol (MCP) server in C# by following the weather quickstart, a developer should confirm that the machine has a recent enough toolchain. Running `dotnet --version` checks that `dotnet` is installed. The version to look for is 10 or higher, because the C# quickstart requires the .NET 10 SDK as a minimum. It also assumes familiarity with C# and with LLMs like Claude.

```bash
dotnet --version
```